The `Anthropic` constructor in the Anthropic TypeScript SDK accepts `maxRetries` and `timeout` as defaults for all requests. `maxRetries: 0` disables retries, and `timeout` is given in milliseconds per attempt. The second argument of a method call changes either value for that call alone. Note that setting `timeout` also switches off the SDK's check for long requests.

```typescript
const noRetryClient = new Anthropic({ maxRetries: 0 });
const oneMinuteClient = new Anthropic({ timeout: 60 * 1000 });

await noRetryClient.messages.create(params, { maxRetries: 5 });
await oneMinuteClient.messages.create(params, { timeout: 120 * 1000 });
```